Requests that start failing on a remaining install right after you remove another install of a Claude Enterprise MCP tunnel can come from revoking a certificate authority (CA) it still used. Recovery means an Owner adds the CA back or you replace it. To avoid this, set aside each fingerprint recorded for remaining installs and added hosts, along with any new CA they have yet to move to. Only the departing install's other fingerprints go to the Owner for revocation under **Certificates**.